**Who shares a `wag` access token**

A `wag` credential (workload authorization grant, in beta in Claude Managed Agents) yields a separate access token for each agent that uses it to call an MCP server. An agent gets its own token for each credential. All sessions of that one agent that use the credential share the token. Two cases borrow the token of the session's agent: an inline agent and an outcome evaluation.